# Forwarding Client Requests Through Go Middleware Without Losing Fields

An internal gateway receives Messages request bodies from other services, logs which model each one names, and passes them to the Claude API through the Anthropic Go SDK. The forwarded body has to match what arrived.

Plain decoding cannot promise that. `MessageNewParams`, `ToolUnionParam` and the other types named with `Param` exist for outgoing requests, and their support for round trips is incomplete. If a caller's JSON contains a key that the struct lacks, an unknown variant of most unions, or an explicit null on a field that isn't a `param.Opt[T]`, re-marshaling can lose it and report nothing.

**Step 1: read.** Call `UnmarshalJSON` so that the gateway can inspect the fields.

**Step 2: attach.** Call `param.SetJSON`, from `github.com/anthropics/anthropic-sdk-go/v2/packages/param`. It is available in SDK v1.20.0 and later.

```go
var params anthropic.MessageNewParams
if err := params.UnmarshalJSON(body); err != nil {
	panic(err)
}
fmt.Println("model:", params.Model)
param.SetJSON(body, &params)

message, err := client.Messages.New(context.TODO(), params)
```

The SDK now transmits `body` rather than the struct's body fields, so treat those fields as read-only. Changing one does not alter the request.

Two other tools may look suitable here:

- `param.Override[T](any)` is more general. For this job `param.SetJSON` is preferred, since it needs no spelled-out type parameter and states the round-trip purpose plainly.
- `.SetExtraFields(map[string]any)`, a method on request structs, adds non-conforming fields to the body and overwrites any struct field whose key matches. For security reasons it should receive trusted data only, so don't copy unvetted caller input into it.